**Decision guide: can this detail go in the output?**

These questions follow the personal-data file in Anthropic's small-business plugin (`small-business/shared/personal-data.md`, in the anthropics/knowledge-work-plugins repository). They cover payment cards and customer contact details.

**Do the rules apply to the skill in use?** They govern `payroll-prep`, `plan-payroll`, `hiring-screener`, `tax-season-organizer`, `ap-processor`, `ticket-deflector` and `month-end-prep` first. A skill outside that list is still covered: it applies the rules as soon as a connector, the plugin's link to a business system, returns one of the personal fields the file lists.

**Is the detail a full card number, a CVV or an expiry date?** If so, it stays out. These belong to the fields that the file says are never reproduced. When an output has to say which card is meant, the last four digits do that, and the file holds that nothing more is ever needed.

**Does a different format change the answer?** For never-reproduced fields it does not. The ban covers chat, HTML artifacts, Notion and Canva pages, spreadsheets, CRM notes, draft emails and log lines alike.

**Is the detail a customer's contact information?** Here the destination decides. Contact details go only where the skill's step sends them: into the CRM of record, or into the draft addressed to that customer. They never go into a shared channel post or an artifact intended for a wider audience.

The two cases differ at the CRM. A customer's contact details may be entered in the CRM of record when the skill's step calls for it, while that customer's full card number may not appear in a CRM note.